Getting a `Message` back from the Claude API in Java takes one call once a client and request parameters exist. The parameters go in as a `MessageCreateParams` object, and the call is made on an `AnthropicClient`, which `fromEnv()` configures using `ANTHROPIC_API_KEY`. In the Anthropic SDK for Java, that call is the `create` method reached through `client.messages()`:

```java
AnthropicClient client = AnthropicOkHttpClient.fromEnv();
MessageCreateParams params = MessageCreateParams.builder()
    .maxTokens(1024L)
    .addUserMessage("Hello, Claude")
    .model(Model.CLAUDE_OPUS_5_6)
    .build();
Message message = client.messages().create(params);
```